`json` tags go on the fields of a struct that acts as the schema in the Claude Go SDK. Struct-as-schema is a beta way to use structured outputs, which make Claude return JSON that matches a schema, and it runs through `client.Beta.Messages.New`. In the contact struct below, `PlanInterest` is tagged `json:"plan_interest"` and `DemoRequested` is tagged `json:"demo_requested"`.

```go
type ContactInfo struct {
	Name          string `json:"name"`
	Email         string `json:"email"`
	PlanInterest  string `json:"plan_interest"`
	DemoRequested bool   `json:"demo_requested"`
}
```